**Practice profile and portfolio register in the ip-legal plugin: a comparison**

Setup of the ip-legal plugin, part of Anthropic's claude-for-legal repository, can produce two files. The cold-start-interview skill writes the practice profile and, when the user shares a portfolio export, seeds the portfolio register.

| | Practice profile | Portfolio register |
|---|---|---|
| File name | `CLAUDE.md` | `portfolio.yaml` |
| Format | Prose with occasional tables | YAML |
| Contents | How the practice works, including its enforcement posture | The extracted registrations |
| Sign of a problem | A skill's output feels off | A renewal flag is missed |

The format difference is a rule: the skill tells Claude to keep YAML out of the profile, even though the register is written in it.

The two files are also corrected in different ways. For the profile, the note Claude gives at the end of setup, titled "Your practice profile learns", explains that output which seems wrong usually points to a position worth tuning, and that the output identifies the position. The note adds that the profile improves with use. For the register, the same note describes the `ip-renewal-watcher` agent, which watches the register and flags renewal deadlines coming up, measured against the user's cadence. A deadline the agent failed to flag is to be read as a register gap to close.

The user's practice documents feed this setup, and the skill warns Claude against skipping them. Its stated reason is that an interview captures what lawyers think their posture is, while their documents show what the posture actually is. The skill counts both as important.